**Why moving from WSL1 to WSL2 gets Claude Code running**

WSL1's loader can't process the program headers of Claude Code's native binary, which changed in a known regression recorded as issue #38788 in the anthropics/claude-code GitHub repository. The cleanest way past it is to switch the distribution to WSL2 by running `wsl --set-version <DistroName> 2` in PowerShell. Staying on WSL1 is also possible by invoking the binary through the dynamic linker. You can tell that this regression is the problem when `claude` fails in WSL with `cannot execute binary file: Exec format error`.